**Prompt injection and Claude Code's defenses**

Prompt injection refers to hostile instructions embedded in a file, a web page, or a tool result that attempt to redirect Claude toward actions you didn't ask for. Claude Code's defenses include the permission system and trust verification. In auto mode, one of the permission modes that set a session's baseline approval behavior, a server-side probe scans tool results for suspicious content and a classifier reviews actions.